Rob Richardson, VP of Product at solar installer Freedom Forever, assessed the company's Claude Agent SDK deployment in Anthropic's case study. "Installation timelines are our most important metric, and we've never had faster timelines and better quality," he said. "I know Claude and our agent system is affecting that." In his view, the main limitation was Freedom Forever's own pace in opening up more workflows and building more tools, not the agent's ability to orchestrate and make decisions.